**A conversation about Agent Skills in Claude Code and the Claude API**

*Priya maintains a backend service that calls the Claude API. Tomas has just started using Claude Code.*

**Tomas:** You uploaded a custom Agent Skill, that bundle of instructions for our changelog format, through the Skills API. Should it show up in Claude Code?

**Priya:** No. Claude Code Skills are filesystem-based and separate from both the API and claude.ai. Custom Skills never sync between surfaces. My API upload isn't available on claude.ai either, and a claude.ai upload would need its own upload to the API.

**Tomas:** So who can use the one you uploaded?

**Priya:** Every member of our Claude API workspace. Sharing on the API is workspace-wide.

**Tomas:** And in Claude Code?

**Priya:** You choose by location. A directory under `~/.claude/skills/` is personal, and one under `.claude/skills/` belongs to the project. Claude Code plugins are a further way to share a Skill.

**Tomas:** I already see a Skill that I never installed, something about the Claude API.

**Priya:** That is the Claude API skill, which comes bundled with Claude Code. It provides up-to-date API reference material, SDK documentation, and best practices for eight programming languages. Anthropic publishes it as open source at https://github.com/anthropics/skills, and it can be installed from that repository too.

**Tomas:** Then the PowerPoint and Excel Skills must be bundled as well.

**Priya:** They are not. The pre-built document Skills for PowerPoint, Excel, Word, and PDF are unavailable in Claude Code.

**Tomas:** For the changelog Skill, then, I put a copy in `.claude/skills/`, and we manage that copy separately from yours.

**Priya:** Right. Each surface gets its own managed copy.